Priya maintains a Node.js service that summarizes support tickets for a small furniture retailer. The service calls Claude through the Anthropic TypeScript SDK, and her team has agreed to move from their older release to version 1. She cloned the SDK's repository, anthropics/anthropic-sdk-typescript, and opened its migration file expecting a checklist of code changes. She found one sentence and a link, and wondered whether her copy was incomplete.

Her copy is complete. The repository's migration file holds no upgrade steps and only points elsewhere. The instructions for upgrading to version 1 of the Anthropic TypeScript SDK are in the migration guide published in the Claude API docs. Priya should open that guide in the Claude API docs and follow it to bring the ticket service up to version 1.